**The email tool is on our allow list. What if the agent uses it for the wrong reason?**

*Our help-desk agent on self-hosted Claude Managed Agents has to be able to send messages. Can a policy tell a good send from a bad one?*

Once your permission policies allow a tool call, they don't stop it. A policy decides each tool call before it runs. If a support ticket tells the agent to send your customer list to an outside address, and the policy allows that call, nothing blocks the agent.

Risk detection is the feature that covers this gap. It has Claude review your agents' sessions and tells you when an agent on your self-hosted server does something risky. Claude can miss risky behavior, so keep your policies in place as well.